**I wrote a class that generates my own video frames for the Zoom Video SDK on Windows. How do I make the SDK use it as a camera?**

Register it through the video helper. The Send Raw Video example in the partner-built Zoom plugin (anthropics/knowledge-work-plugins, Windows Video SDK skill) first gets the helper and returns if it is null. It then creates a `VideoSource`, its own class implementing `IZoomVideoSDKVideoSource`, passes it to `setExternalVideoSource`, and compares the result with `ZoomVideoSDKErrors_Success`:

```cpp
IZoomVideoSDKVideoHelper* videoHelper = sdk->getVideoHelper();
if (!videoHelper) return;

VideoSource* videoSource = new VideoSource();

ZoomVideoSDKErrors err = videoHelper->setExternalVideoSource(videoSource);
if (err != ZoomVideoSDKErrors_Success) {
    std::cout << "setExternalVideoSource failed: " << err << std::endl;
    return;
}
```

After a successful registration, the example calls `videoHelper->startVideo()` to begin sending frames from this virtual camera.